"Who kicked this one off?" A furniture maker's design lead asks that about a Slack exchange with Claude, and the developer finds `user` empty in the session record.

In the Compliance API's list of remote sessions (cloud sessions, for Claude Enterprise organizations), a Claude Tag session started by a Slack mention is agent-owned: `user` is `null` and `agent_id` carries a `cagt_` ID. The field to read is `started_by_user`, which identifies the human who started an agent-owned session.

It has two limits. The value is filled only when a starter is recorded, so a Claude Tag session can have `started_by_user` of `null`, and the tool needs an "unknown" label. On user-owned sessions the field is always `null`, and `user` names the owner. Both fields come from `GET /v1/compliance/apps/sessions/remote`, which requires `read:compliance_user_data`.